`end_turn` can arrive while an async call is still running on the Claude Messages API. With async tools on Claude Opus 4.8 and newer models, Claude may tell the user something, call no tool and end its turn, which is normal and doesn't end the work. A loop that stops on `end_turn` quits too early, and so does a loop built on this condition:

```
while stop_reason == "tool_use"
```

The loop should instead wait for the running call to finish and send its result in a new `user` message.